Non-transfer of prompt wins is the reason a cost-reduction search for a Claude-powered app freezes the model before tuning the prompt. A prompt win is an eval score gain produced by editing the prompt. In benchmark measurements, gains of +30 points and +15 points on two model families were each specific to the model they were found on. In one further case, a newer model had a failure mode that prompt changes could not address at all. These figures show the shape to expect and should be re-measured on the app's own eval.